Claude Artifacts, Anthropic's feature for making content through a conversation with Claude, accepts several starting points for presenting numbers. It can begin from a spreadsheet, a report, or a live connection to a CRM such as Salesforce or to the user's data platforms. What comes back is a dashboard or a deck.